Start at a workspace, where a request to Claude runs, and trace upward. The workspace is held by a Claude Console organization, the kind for building with the Claude API. That organization may stand alone, or it may be linked, possibly beside a Claude Enterprise organization used for Claude apps, under one more container. This top container, which a company with Claude Enterprise normally has, is the parent organization.